While closing the month, a dental-supply reseller named Gloria notices a vendor bill waiting in Ramp and thinks it would be handy to approve it on the spot. She also sees an employee reimbursement that appears in two systems.

The month-end-prep skill in Anthropic's Small Business plugin acknowledges that Ramp can write, but the close is not where it writes. During the close, Ramp is read only, for card spend, bill status and account balances. Approving a bill or marking it ready to sync belongs to a different skill, `ap-processor`, which has its own payment gate. Gloria's approval goes through that skill.

The repeated reimbursement is a known overlap: reimbursements in Ramp overlap those in Expensify. The skill's instruction is to count them once.